A bike-rental booking assistant on Amazon Bedrock uses a model ID whose prefix keeps requests inside one geography. To adopt Claude Sonnet 5.6, the developer plans to keep the old prefix and change only the model name, having seen that the listed ID begins differently:

```text
global.anthropic.claude-sonnet-5-6
```

The first part of that ID controls routing. With the `global` prefix, AWS may route requests worldwide. Keeping requests in a single geography requires that geography's prefix in its place.

Reusing the old prefix is not guaranteed to work, because Claude Sonnet 5.6 might not take it. The developer should check which prefixes Claude Sonnet 5.6 takes before switching the assistant over. If the current one is accepted, requests can stay in that geography; choosing the `global` ID means accepting worldwide routing. The `global` ID shown is for the `bedrock-runtime` endpoint.